On his first day, Kofi clones the team repository onto a new Windows laptop, starts Claude Code and invokes the team's `setup-check` skill. Nothing runs, and this message appears:

```text
Skill setup-check requires bash (`shell: bash` in frontmatter) but Git Bash was not found
```

The skill uses injected commands, shell commands that Claude Code runs before sending the skill's content to Claude. Its frontmatter contains `shell: bash`. When bash isn't available, as on Windows without Git Bash, that combination fails the invocation before a single command executes. It is the only pairing of `shell` value and environment that fails outright.

Kofi can install Git Bash so that bash is available. Alternatively, the skill's author can drop the `shell: bash` line, in which case a machine without bash runs the commands through the PowerShell tool, so they would have to be valid there.